A tiered activity phase in the science teacher plan of Anthropic's `k12-lesson-differentiation` skill opens with one "ALL STUDENTS" sentence describing the shared setup, with the same phenomenon and the same materials for everyone. A single `table` block comes next, and three labeled paragraph stacks are never used in its place. The columns are Below (Group A), At (Group B) and Above (Group C). There are two rows: "Students do", limited to 25 words per cell and written in fragments, and "Worksheet tasks", limited to 40 words per cell.